**How Claude Desktop fetches and filters server-supplied settings**

Unrecognized keys in a bootstrap server's JSON never take effect in Claude Desktop: the app checks every key against the response schema, discards what it doesn't recognize, and applies the remainder. The names to use are the ordinary managed-configuration key names from the configuration reference, such as `inferenceProvider`. The JSON arrives at launch, once the app has authenticated and called the organization's HTTPS endpoint with `Authorization: Bearer <token>` or the configured request headers. That call is a `GET` to the address stored in `bootstrapUrl`.